`auth.claude.com` is the authorization server that Anthropic runs for Claude Platform OAuth apps, including apps for Linked billing (beta). Each request an app makes to it carries the app's client ID, and that covers the redirect that brings a customer to the approval page. The client ID is a public value that starts with `clid_`, and the developer copies it from the top of the app's page in the Claude Console.